Nine months is how long Shopify's engineers worked to ready their platform for Black Friday, and agents of their own assisted by reviewing deploys and proposing load tests. Both the figure and the description of the agents' work come from the listing for a December 3, 2026 webinar on claude.com, called "Engineers, agents, and Black Friday: what Shopify learned at peak."